The confidence band formula in cash-flow-snapshot, a skill in Anthropic's Small Business plugin, divides the standard deviation by the mean payment lag. When the mean lag is 0, as with immediate-payment customers like Square POS, the result is a divide-by-zero error or an infinite band. The skill handles this with a threshold: if the mean lag is ≤ 1 day, `band_pct` is set to 5% (low variance, near-immediate settlement) and the division is not attempted.